**Status color tokens in Claude Code themes**

`success`, `error`, `warning` and `merged` are the four status color tokens of a Claude Code custom theme. `success` colors success messages and passing checks. `error` colors error messages and failures. `warning` covers warnings, caution messages and the auto mode indicator. `merged` colors the merged pull request status. They are set in the `overrides` object of a JSON theme file in `~/.claude/themes/`:

```json
{
  "base": "dark",
  "overrides": {
    "success": "#50fa7b",
    "error": "#ff5555",
    "warning": "#f1c40f",
    "merged": "#bd93f9"
  }
}
```